`session_thread_id` is a field on the `session.thread_*` webhook events of Claude Managed Agents, added on June 9, 2026. It identifies the multiagent thread that triggered the event. A webhook handler that receives an event whose type matches `session.thread_*` reads this field to attribute the event to the thread it came from.